The Chariot plugin for Claude covers more of a nonprofit's gift processing than individual donations. It lets users manage the custom properties and policies that automate their donation pipeline. Users can also read three kinds of financial records, namely deposits, ledger transactions and invoices, and they can export their data for reporting.